Imagine a shell where an API key is set in `ANTHROPIC_FOUNDRY_API_KEY`, an `az login` session is active, and a bearer token is exported too. Claude Code on Microsoft Foundry authenticates with the bearer token in this situation, not with the key and not through the Azure SDK default credential chain. Of the three authentication options, the one with the highest precedence is `ANTHROPIC_FOUNDRY_AUTH_TOKEN`.